**Four editing passes over a crowded custom tool list**

An agent on `claude-opus-5-6` in Claude Managed Agents (beta) has collected two dozen custom tools, which are operations that the application executes when Claude requests them. The passes below put such a list in order.

**Pass 1: merge.** Look for tools that act on the same thing. `create_pr`, `review_pr` and `merge_pr` can become one tool with an `action` parameter. Fewer and more capable tools reduce ambiguity about which to select and make the set easier for Claude to navigate.

**Pass 2: prefix.** If the remaining tools cover several services or resources, start each name with its resource. `db_query` and `storage_read` show at a glance which system they touch, and selection stays unambiguous while the library grows.

**Pass 3: describe.** Spend the most effort here, because extremely detailed descriptions influence tool performance far more than anything else. Give each tool three to four sentences, or more if it is complex. Check each text against four questions:

- Does it say what the tool does?
- Does it say when to use the tool and when to avoid it?
- Does it explain every parameter and its effect on behavior?
- Does it state important caveats or limitations?

A merged tool needs its `action` values explained under the third question.

**Pass 4: trim the output.** Read a sample result from each tool and delete the fields Claude does not need for its next step. Oversized responses waste context and make it harder for Claude to extract what matters. Where a result points to an item, use a semantic and stable identifier such as a slug or UUID in place of an opaque internal reference.